A packing question and a weather tool reach Claude together, in the same JSON body. The question sits in `messages` as a `user` entry, while the tool's definition sits in `tools`. Alongside them, `model` selects a model such as `claude-opus-5-6`, and `max_tokens` holds a value such as `4096`. A body like this is the first request of a tool loop on the Claude Messages API.

```json
{
  "model": "claude-opus-5-6",
  "max_tokens": 4096,
  "messages": [{ "role": "user", "content": "What should I pack for Lands End today?" }],
  "tools": [
    {
      "name": "get_weather",
      "description": "Get the weather forecast for a city.",
      "input_schema": {
        "type": "object",
        "properties": { "city": { "type": "string" } },
        "required": ["city"]
      }
    }
  ]
}
```